A price-comparison agent crawls shop websites for several minutes. To be helpful, the developer packs the first scraped page into the immediate reply, ending with "Lowest price found: $49." The agent, on `claude-opus-5-6`, reports $49 as the answer while the crawl is still going.

With async tools on the Claude Messages API, the immediate reply is a running result: a `tool_result` with `status: "running"`. A call's first running result should be short, because content that reads like a final outcome can lead `claude-opus-5-6` to treat the call as finished. Text from sources outside the developer's control, such as scraped pages, should also stay out of that first result.

```json
{
  "type": "tool_result",
  "tool_use_id": "toolu_01",
  "status": "running",
  "content": "Crawl c-17 is still running."
}
```

Prices and other output go in late results, which are later `tool_result` blocks with the same `tool_use_id`. The request also declares the `wait_20261101` tool.